Harbor staff at a ferry operator want each warning email about a risky agent session to open the web console with one click. On a self-hosted Claude Managed Agents server, those links in risk detection emails depend on the `console.url` setting, and the value has two rules. It must be an `https` address, and it may hold only the scheme, host, and port.

The developer's first try, `http://agents.example.com:8443`, breaks the first rule, and the server log shows `console.url is not an https URL`. A second try, `https://agents.example.com:8443/console`, breaks the other rule and produces `console.url carries a path`. The value that satisfies both is `https://agents.example.com:8443`, with nothing after the port. A server restart follows the correction.